**Office hours transcript: preparing to write a Claude CMEK key policy**

An AWS administrator came to office hours before creating an AWS KMS key for customer-managed encryption keys (CMEK), the feature that lets Claude Platform or Claude Enterprise use an organization's own key.

**Administrator:** Which AWS permissions should my login have?

**Host:** Two: `kms:CreateKey` for making the key and `kms:PutKeyPolicy` for setting its policy.

**Administrator:** Is anything needed from the Claude side?

**Host:** Yes, the Anthropic organization ID. Use the bare UUID and leave off the `org_` prefix.

**Administrator:** Where does my colleague find it?

**Host:** In the Claude Console it is on the Organization page, https://platform.claude.com/settings/organization. In claude.ai, open **Organization settings** and go to **Organization and access**.

**Administrator:** And where does it go?

**Host:** It replaces `<ORGANIZATION_UUID>` in the statement that allows encryption and decryption:

```json
{
  "Sid": "AllowAnthropicCMEKCrypto",
  "Effect": "Allow",
  "Principal": {
    "AWS": "arn:aws:iam::915198916910:role/anthropic-cmek-client-us"
  },
  "Action": ["kms:Encrypt", "kms:Decrypt"],
  "Resource": "*",
  "Condition": {
    "StringEquals": {
      "kms:EncryptionContext:anthropic:org_uuid": ["<ORGANIZATION_UUID>"]
    }
  }
}
```

**Administrator:** Could I delete the `Condition` block for now and fill it in once I have the ID?

**Host:** No. Without the `kms:EncryptionContext:anthropic:org_uuid` condition, verification of the key fails. Get the ID first.

**Administrator:** One more thing. We limit AWS KMS access by IP address.

**Host:** Then that restriction has to allow Anthropic's outbound IP addresses, and the change belongs ahead of the CMEK setup.